The Video SDK triage intake in the Zoom plugin for Claude attaches hints to two of its five symptom categories. For video that does not render or a self-view that shows black, it says the cause is often browser or device permissions, or lifecycle ordering. For performance, latency and freezing problems in the Zoom Video SDK, it notes that browser differences matter.